If you want the Code tab of Claude Desktop to run on a supported cloud provider such as Amazon Bedrock or Claude Platform on AWS, the product to use is Claude Desktop on 3P. Desktop also has the option of connecting via an LLM gateway. On other Claude Code surfaces, third-party provider support is available in the CLI, in VS Code, and in JetBrains, where the CLI is what runs inside the IDE's terminal.